**The number 20 in Managed Agents credential storage**

Twenty is the ceiling to remember when collecting secrets for agents on Claude Managed Agents, currently in beta. A set of 21 credentials does not fit in one place, whether they are for MCP servers or are environment variables. The limit belongs to the vault: it is stated per vault, as at most 20 credentials, and it covers every credential type.